**Q: I'm new to this. I scanned my repo with the Claude Security plugin for Claude Code a while back and have changed a lot since. Can I still get fixes from that old report?**

Only if the report still describes the code you have. The job you want is "Suggest patches," in the `/claude-security` menu. It turns a report's findings into patch files that you apply when you choose, working either from an existing report you pick or from a fresh scan it runs first. The plugin will not draft a fix against code the scan never saw. If your report has gone stale, it tells you so rather than patching from it, and the fresh-scan route is then the one available to you.